A team lead notices that a developer's Claude spending cap went up although no one on the admin team remembers approving it. List Effective Spend Limits (`GET /v1/organizations/spend_limits/effective`), the beta Claude API endpoint for Claude Enterprise organizations (Claude Console organizations are not supported), shows whether the increase was automatic. Each row's `auto_raise` field describes an automatic raise of the limit named by `spend_limit_id`. It is filled in only when two things hold: `source` is the member's own per-user limit, with type `user`, and that limit has an automatic raise. In every other case it is `null`. When present, its `spend_limit_increase_request_id` is the tagged ID, beginning with `slir_`, of the spend-limit increase request whose automatic approval set the limit.